HTTP middleware was added to the Anthropic Ruby SDK's client in version 1.49.0, released on 2026-06-18. That version also added support for the new `code_execution_20260120` tool. Eleven days later, on 2026-06-29, version 1.51.0 of the Ruby SDK added support for the 20260318 version of the web fetch tool.